**Filed a ticket against our harness team for every thinking mismatch entry Claude reports. They closed half as "not a bug". Are they right?**

Probably, if the closed half were `model_binding_mismatch`. Preserved thinking on the Claude API runs two checks on a replayed `thinking` block, and their results share one response. The model check asks whether the current model can read a block another model produced; its `model_binding_mismatch` entries are expected after a model switch and are unbilled. The prefix check asks whether the conversation ahead of the block is unchanged; its `prefix_binding_mismatch` entries mean something earlier was edited. Only `prefix_binding_mismatch` is a finding about the harness, the code that builds your requests. Ticketing the other kind mistakes the model check for the prefix check.